Halfway through generating a long quest outline, a tabletop campaign planner loses its connection. The app streams JSON from Claude Opus 5.6, and its HTTP client gives up after 15 seconds without data. Short quests finish, but longer ones sometimes go quiet and get cut off.

The client setting is too tight for streamed structured outputs, the Claude API feature that makes a response follow a schema. The output comes in pieces, and the size of those pieces might change, so a steady flow of data isn't promised. When a pause runs long, the API sends `ping` events, and as much as 30 seconds can pass between two of them.

The developer should raise the idle timeout above 30 seconds. A 15-second limit can expire before the next `ping` event has a chance to arrive. The app's code also shouldn't depend on a fixed piece size.